**Worked example: reading a drawing into a C2 model**

Suppose the rfq-to-quote skill of the Claude for Manufacturing plugin reaches a machined bracket with a drawing and no routing. The line takes path C2, in which the model is built from the drawing. Its instructions lead Claude through the drawing as follows.

*Stock.* The drawing's material spec gives material, form and size. Claude adds the cleanup allowance to the part envelope, notes where that allowance came from, and compares the total with the stock. In this case the bracket fits only without cleanup, so the part is flagged.

*Datums.* The drawing identifies the feature for datum A, which makes A `stated`. Datum B appears in a feature control frame with no feature identified, so it is assigned from the dimension scheme and marked `inferred`. B becomes a question for the estimator at Gate 3, as every inferred datum does.

*Features.* Modeling goes prismatic first: sketch, extrude, hole or cut, fillet, chamfer. Each feature row holds the dimension, the tolerance as read, the `reading_basis`, and the view and zone. Three cases turn up on the bracket:

- A hole has its own tolerance, which is recorded as read.
- A slot is covered by a general note, so the row applies that tolerance and cites the note. The skill counts this as reading.
- A chamfer has no tolerance and no note covers it. No value is invented, and the feature goes on `unreadables`.

*Read-back.* Claude reads the bodies, bounding box and volume from the model and checks them against a hand calculation from the drawing's dimensions. Both results are recorded in `model_checks`.

As on every path, an integrity check runs before and after the CAD work, and the line stops at Gate 3.